After pushing a new Claude Code policy to a spare laptop, Tomás, a desktop engineer at a game studio, sees the word `loaded` next to an add-on he meant to block. He suspects the rollout failed.

It may be working. His policy allows only the studio's own mods (plugins that run code inside Claude Code) through the `allowManagedModsOnly` option in managed settings. To confirm it, he starts a session on the test machine and reads the debug log:

```bash
claude --debug
```

The studio's mod, listed in `prependPlugins`, should have `tier prepend` on its `hooks module` line. A mod the user installed should produce this line:

```text
refused by cc-plugin-sec-default: mods are limited to your organization's by policy (allowManagedModsOnly)
```

An earlier line still says that the user mod's hooks module `loaded`, even when the mod is refused. Tomás therefore searches for the refusal line.